**`trajectory/scores.tsv` and the two report builders**

`trajectory/scores.tsv`, the case-by-round score table of a `/claude-api hillclimb` loop on a Claude-powered app, is an output of the report builder. The builder comes in a full version and a lite version, and both calculate the table identically. Their input is the set of `results.jsonl` files, which hold the per-case results of each round. The eval runner, the program that executes the cases, has no part in writing the table, so it can't drift away from the recorded results.